**Q: Where do a Cowork task's transcript and uploads end up on the computer, and do they ever get cleaned up?**

Each Cowork (local mode) task has its own folder inside `local-agent-mode-sessions`, in the Claude Desktop data folder. It holds the task's transcript, uploaded files, and outputs.

With the HIPAA configuration applied, Claude Desktop deletes tasks that have been inactive for longer than `cleanupPeriodDays`, including starred and archived ones. That value is a Claude Code managed setting. Without a managed value, Claude Desktop uses the one in the member's `~/.claude/settings.json`, or 30 days.

There is one exception: task folders for background sessions that Dispatch created stay until you delete them. The cleanup check also runs only while Claude Desktop is open and online, can read `cleanupPeriodDays`, and has the tasks' owner signed in and switched to your organization.